**Q: My habit is to start a Claude Code session at normal speed and flip `/fast` on an hour in, once things get intense. I figured that saves money. Does it?**

The switch itself has a cost. Fast mode, which runs supported models such as Opus 5.5 faster at a higher per-token rate, is most cost-efficient when enabled at the start of a session rather than mid-conversation. The first time you enable it in a conversation, everything in the conversation so far is billed as a cache write at fast mode pricing, and that charge is smallest at the beginning. If you expect to want the speed, turn it on when the session opens.